A maintenance planner has just answered questions about which timezone each plant system uses, but he was going partly from memory and would like proof that the answers hold. The Claude for Manufacturing plugin's `onboarding` skill builds in that test. After the time interview in Step 4, Claude is told to run the offset self-check, also called the clock-skew check. It takes one event that was recorded in two systems, converts both timestamps using the time declarations just captured, and reports the observed skew, the difference that remains between them. A non-zero skew means the declared time configuration is wrong. According to the skill, catching that error at this stage "is the entire point of the step"; `reference/time-config.md` explains how to read each result.